A freelance social media manager must quote a client for an 8-second clip and confirm that the shape the client wants is supported. She would rather see current values than rely on memory.

The QuickDesign skill in anthropics/claude-plugins-community gives two QuickDesign CLI commands for live facts about Sora 2 Image-to-Video, whose slug is `sora2-i2v`:

```bash
quickdesign cost sora2-i2v -d 8
quickdesign video models | jq '.data[] | select(.slug=="sora2-i2v")'
```

The first checks what an 8-second Sora 2 clip costs. The second lists QuickDesign's video models and uses `jq` to keep only the entry whose slug matches. She needs that entry because the skill does not write out Sora 2's aspect ratios and resolutions and refers to the registry for them.